**"Handle responses with no text"**

This Claude Opus 5.6 migration step is for Messages API applications in which the model answers through a tool. Such an application has to cope with a response that contains no text once it runs on `claude-opus-5-6`. The step has no restriction by starting model, so it covers moves from Claude Opus 5.5, 5, 4.8, 4.7, 4.6, 4.5 and 4.1 as well as from Claude Sonnet 5.6, 5.5 and 5.